**I've heard that in anthropic-sdk-python you should keep edits to generated files tiny, because regeneration wipes them or big diffs conflict. True?**

Neither part holds. Edits to generated files survive regeneration, because new generator output is merged with them. That merge can conflict, though, and the repository's CLAUDE.md puts the rule as "Where the lines go matters, not how many." Changing lines that the generator writes, such as a method's parameters or the way it builds the request, is likely to conflict the next time the OpenAPI spec changes. Adding lines of your own, such as a new method or a block inside a method body, is usually fine, even when the addition is large.